**Google Drive connector for Claude**

The Google Drive connector gives Claude the ability to search a person's Drive files and read them. It is one of several connectors, meaning integrations between the Claude apps and an outside service, that cover Google products. Each has its own subject: Google Drive is for stored files, Gmail is for searching and analyzing emails, and Google Calendar is for meetings, availability and events.